A lawyer at a software company mostly drafts the contracts customers sign. He has filled in questionnaires before that asked what he would tolerate from suppliers, which gave answers useless for his work.

The commercial-legal plugin in Anthropic's claude-for-legal repository handles this with a playbook side, chosen in Part 1 of its cold-start interview: sales-side (the company is the vendor), purchasing-side (the company is the customer), or both. The cold-start-interview skill tells Claude to frame every Part 2 playbook question in the voice of the side being built. Sales-side questions concern what the company offers on its own paper: "what cap do we offer". Purchasing-side questions concern what it accepts from counterparties: "what cap do we accept from vendors". The instruction ends with "Never mix." The side matters because review skills check a contract against the matching side's playbook only.